**Q: Our setup exposes the Workday tools, but the session can't read MCP resources. I gather the Sana from Workday plugin for Claude has a fallback for that. True?**

True. Sana from Workday includes a skill named `workday-tools-only` for this case: a Workday session that has tools but cannot read MCP resources. The skill's description identifies the condition by what is missing, namely that there is no `ListMcpResourcesTool` or `ReadMcpResourceTool`. In such a session, it tells Claude to prefer two other tools as the substitute, `list_workday_plugin_skills` and `get_workday_plugin_skill`. The skill is one of five that the plugin's Claude marketplace listing shows as included.